**I've heard Cowork Memory is just claude-mem under a different name. Have I got that right?**

Not according to its listing in the Claude marketplace. The Cowork Memory plugin is described there as "Inspired by claude-mem, rebuilt natively for Cowork." So claude-mem is credited as the inspiration, but the listing presents Cowork Memory as a rebuild made for Cowork, not as a renamed copy. What the rebuilt plugin provides is persistent memory across Cowork sessions, and its listing says it automatically recalls past decisions, file changes, insights and errors.